`claude_artifact_organization_pin_updated` and `claude_artifact_type_pin_updated` are the two artifact pinning activities in the Claude Compliance API (`GET /v1/compliance/activities`). The first records an artifact being pinned so that members see it first among the organization's shared artifacts, or that pin being removed. The second records pinning or unpinning for an artifact type, for example a design system pinned so every member sees it in their picker. Neither pin changes who can open the artifact.